The read-only list of a Claude Tag Bundle, `read_only_repositories`, takes a single entry form: `owner/repo`, which names one repository on github.com. An entry such as `acme/api` fits. The wildcard forms `owner/*` and `host/owner/*` don't, and neither does the GitHub Enterprise form `host/owner/repo`. Those three forms are taken only by the write access list, `repositories`. This rule is part of the beta Claude Tag API, which only Claude Enterprise organizations can use.